Each time Yuki edits the prompt behind her company's support-reply tool, she pastes in five sample emails and judges the answers by eye. She cannot tell whether a change helped. The "Prompt evaluation" module of the Claude Academy course "Building with the Claude API" addresses this subject. An eval is short for an evaluation, and after an opening lesson named Prompt evaluation the module continues with A typical eval workflow, Generating test datasets, Running the eval, Model based grading and Code based grading. Generating test datasets speaks to her small pile of samples, and the two grading lessons speak to her judging by eye. The module closes with the Quiz on prompt evaluation, which is listed at 5 minutes and is quiz 2 of the course's 8. The next lesson after it is Prompt engineering.